`stopShareScreen`, `pauseShareScreen` and `resumeShareScreen` control an outgoing screen share in the Zoom Video SDK for Web. All three are awaited methods on `stream`, the media stream returned by `client.getMediaStream()`. The first ends the share, the second pauses it, and the third continues a paused share.

```javascript
await stream.pauseShareScreen();
await stream.resumeShareScreen();
await stream.stopShareScreen();
```